**Two validation errors for wrong role or wrong value**

A Claude API request with the turn-scoped system messages beta enabled (`mid-conversation-system-clear-at-2026-08-21`) can be rejected with either of these:

```text
messages.3.clear_at: clear_at is only permitted on role 'system' messages
messages.3.clear_at: Input should be 'next_user_message' or 'never'
```

The first means the field was attached to something other than a system message, such as a user message. The second means its value was neither `"next_user_message"`, which limits the text to the current turn, nor the default `"never"`. Both point to misuse of `clear_at`.